**I'm new to the Claude API and my account is on the Start tier. I assumed only the Scale tier gets a rate limit allowance for fast mode on Claude Opus 5.5. Did I get that right?**

That assumption is mistaken. When Anthropic took fast mode for Claude Opus 5.5 out of research preview, three usage tiers each got a default fast mode rate limit for that model: Start, Build, and Scale. Your Start tier account is therefore among those covered by a default limit for fast mode on Claude Opus 5.5.

The same announcement also ended the need to request access. You can use fast mode with Claude Opus 5.5 without asking for it, and the `fast-mode-2026-02-01` beta header from the preview is no longer needed for this model.